`onFailure` is an optional field on a Claude Code HTTP hook, the handler type that sends event JSON to a URL in a POST request. It determines whether the action that triggered the hook goes ahead when the hook fails. The two accepted values are `"continue"` and `"block"`. The field requires Claude Code v2.1.295 or later.

```json
{
  "type": "http",
  "url": "https://hooks.example.com/pre-tool-use",
  "onFailure": "block"
}
```